The fields of `BetaConfirmContext` tell a `confirm` approval callable what Claude is about to do in the browser toolset, a beta feature of Anthropic's SDKs. In Python:

```python
from anthropic.tools.browser import BetaConfirmContext

def confirm(context: BetaConfirmContext) -> bool:
    name = context.member            # the action's name
    args = context.input.to_dict()   # the call's input
    page = context.tab_url           # may be None
    ...
```

Check `tab_url` before parsing it, because a tab may have no URL. TypeScript spells that field `tabURL` and keeps the names `member` and `input`.